A Canva design can be full of default placeholder graphics even though its autofill job reported no problem. This happens when an `asset_id` was empty, stale or wrong-typed: Canva still accepts the request, produces a design and returns `status: success`. In one example, the owner opens the carousel and finds stock landscape graphics in 3 of 4 designs. The only way to know is to look at the rendered output. Anthropic's small-business plugin gives this warning in the gotchas file of its social-content-engine skill.